On a Claude Managed Agents session stream, the `session.usage` event delivers the final cost of the work that hit the budget cap. It is a snapshot of cumulative usage and tracked list cost, and it always comes immediately before the `session.status_idle` event with `stop_reason: budget_reached`. A client that is already reading the session stream therefore has the figure without making an additional fetch.